A product manual stored as a PDF on the machine running a Java service can be uploaded to the Claude API with two settings: the content, supplied as an `InputStream` opened from the file's path, and the content type `application/pdf`. The Anthropic Java SDK takes both on the `MultipartField.<InputStream>builder()` chain. Place this expression inside `FileUploadParams.builder().file(...)`, build the params, and hand them to `client.files().upload(params)`, which returns a `FileMetadata`.

```java
MultipartField.<InputStream>builder()
    .value(Files.newInputStream(Paths.get("/path/to/file.pdf")))
    .contentType("application/pdf")
    .build()
```